**Which hostname gets proven when the homepage starts with `www.`**

A homepage at `https://www.example.com` leads to proving `example.com`, because Linked billing drops a leading `www.` from the hostname. Subdomains need no separate proof once that is done, and the proven state persists. The resulting hostname is what the Claude Platform OAuth beta calls a domain, and since it comes from the homepage, it is the Linked billing app's domain.